If a `tool_addition` or `tool_removal` block references a name that the request's `tools` array does not declare, the Claude Messages API rejects the request with a 400 error. These blocks belong to mid-conversation tool changes, a beta feature for adjusting tool availability between turns. On the Claude API specifically, the failure can be recognized by reading `error.details.error_code`, which is set to `tool_reference_unresolved`.